Text and files that come out of Claude are marked by different methods, which complement each other. For generated text, the mark sits inside the text itself and is called an embedded watermark. For generated files, where the file type and platform support it, the mark is signed metadata attached to the file, known as a Content Credential and built on the C2PA open standard. Together these two techniques are how supported Claude models mark the content they generate and process.